`design-space-explore` is a skill in the Claude for Manufacturing plugin that produces variants of a CAD model that already exists. Through the plugin's CAD adapter it does four things: it reads parameters, applies parameter sets, reads properties and creates variant documents. The adapter reference, `cad-adapter.md`, puts a firm limit on its scope in one bolded sentence: "It never designs from scratch."